The `rtms` skill is the one to use in the Zoom plugin for Claude when a project needs real-time audio, video or transcript data. RTMS stands for Realtime Media Streams. The plugin's `setup-zoom-websockets` skill covers event notifications such as meeting and user events, and it directs media work elsewhere with this instruction: "For real-time audio/video/transcript data, use the **rtms** skill instead."